Before a finding can appear in the report or be counted, a separate clean agent must confirm it. That agent is handed only the claim and its coordinates, and the original trace and notes are withheld. Items it refutes or cannot resolve are written down apart from the confirmed ones. Inventory entries that are not findings skip this review and rest on their recorded traces. This adversarial validation is step 7 of the early reachability audit, stage 2 of the Claude Security plugin's attack-surface-analysis skill.